**What is this "prefix check" that runs when I send thinking blocks back to Claude?**

On Claude Platform, a request that returns thinking blocks to a model with preserved thinking, such as Claude Opus 5.6 or Claude Sonnet 5.5, goes through a prefix check. This applies to every such request, not only to the first follow-up. The check looks at each block's prefix, meaning everything that sat ahead of the block when Claude wrote it: the `system` prompt, the `tools` definitions, and all earlier messages. So if a conversation holds three thinking blocks, each has its own prefix, and the third block's prefix covers more of the conversation than the first block's does.